**Where the files go for single-cell analysis in Claude Code**

To give Claude Code guidance on deep learning-based single-cell analysis, a user needs one file to end up at a specific location on their own computer:

```
~/.claude/skills/scvi-tools/SKILL.md
```

Getting it there means creating a new `scvi-tools` folder under `~/.claude/skills/` and extracting the downloaded ZIP into that folder. The ZIP in question is the one for the `scvi-tools` skill, the scVI-Tools skill bundle.